**Q: My Windows app only needs to show a remote participant's shared screen in a window, with no recording or analysis. I assume I can skip raw frames in the Zoom Video SDK. Correct?**

Correct. The Windows Video SDK guide in the Zoom plugin, a partner-built Claude plugin in Anthropic's knowledge-work-plugins repository, recommends the Canvas API for screen share subscription. With it, the SDK renders the shared screen directly to your app's window handle (HWND).

The guide's other approach, the Raw Data Pipe, is labeled advanced. It is meant for cases where the app must process the shared screen frames itself, and the guide lists recording, effects and computer vision as examples.